# True or false: five claims about OpenTelemetry in the Anthropic SDK

A span records one operation, and a tracer provider creates spans and passes them to an exporter. Judge each claim before reading the answer.

**1. Breaking out of a stream's read loop ends its span.**
False. The `anthropic.messages.create` span stays open until the stream is fully read or closed. Close any stream that you stop reading early.

**2. Tracing a Managed Agents self-hosted sandbox requires setup in the worker process and a network rule.**
True. Set up SDK tracing where the environment worker runs (Python, TypeScript, or Go SDK), and let the sandbox send traffic to your observability platform or OpenTelemetry Collector.

**3. In Go, spans that a tool creates nest under the tool span whichever context they start from.**
False. Start them from the `ctx` that the tool runner hands to the tool. In any language, nesting problems call for two checks: that the SDK is called from inside one of your spans, and that the tracer provider is set up properly.

**4. An unrelated dependency can break tracing in the Java SDK.**
True. One that sets `opentelemetry-api` below 1.57.0 keeps spans from the registered tracer provider or trace context from the API. Move to 1.57.0 or later.

**5. In TypeScript, "Named export 'SeverityNumber' not found" forces you to drop `@opentelemetry/sdk-trace-node`.**
False. The import of `@opentelemetry/exporter-trace-otlp-http` fails because versions from 0.300.0 need a newer `@opentelemetry/api` than that package allows. You can keep it by installing an earlier exporter:

```bash
npm install @opentelemetry/exporter-trace-otlp-http@"<0.300"
```

Only the latest exporter requires replacing it, with `@opentelemetry/api`, `@opentelemetry/sdk-trace`, `@opentelemetry/context-async-hooks` and `@opentelemetry/core`.